`$SANDBOX` names the sandbox whose `/workspace` files you are saving from self-hosted Claude Managed Agents on Kubernetes. Its value is `.status.sandbox.name` from `kubectl get sandboxclaims`, or the `NAME` column of `sandboxes` on Google Kubernetes Engine (GKE). The `anthropic.com/session-id` label tells you which session the sandbox serves. Put the environment's namespace after `-n`:

```bash
SANDBOX=<sandbox-name>
kubectl -n cma exec "$SANDBOX" -c worker -- tar -C /workspace -cf - . > "$SANDBOX.tar"
```